**Q: I thought RAG was only a trick for handling one oversized file. We have a whole library of reports. Is it any use for us?**

Retrieval Augmented Generation (RAG) works across document collections, not just single files. The technique breaks documents into chunks and sends Claude only the chunks relevant to each question, and it scales both to very large documents and to multiple documents. For a library of reports, you chunk the files and retrieve the pieces that match what a user asks. Claude can then focus on only the most relevant content. You will need a preprocessing step to chunk the documents and a search mechanism to find the right pieces.